Scholarship applications at a community foundation must pass the same checks every time: all required boxes filled, dates in order, essay under the word limit. The current instructions ask Claude to write a checking routine for each application, and two identical submissions recently got different verdicts.

Checks of this kind are deterministic, meaning that the same input should always give the same result. In an Agent Skill, a folder of instructions and files for Claude, deterministic operations belong in a bundled script. The developer writes `validate_form.py` once instead of asking Claude to generate validation code, and `SKILL.md` says to run it.

Pre-made scripts are more reliable than generated code and stay consistent across uses. They also save time, since no code has to be generated, and tokens, since Claude runs them through bash and only the output enters context.